A hotel concierge app has a helper agent paused on a request to book a dinner table, but the guest has already checked out. The developer wants to put the helper away and suspects the pending request must be answered or cancelled first.

It needn't be. In Claude Managed Agents (beta), each helper works in a session thread, and archiving a thread succeeds only if it is `idle`. A thread waiting on `requires_action`, meaning it needs something from the client such as a tool permission, counts as idle and can be archived directly. The Python SDK call takes the thread ID and the session ID:

```python
archived = client.beta.sessions.threads.archive(thread.id, session_id=session.id)
print(archived.status, archived.archived_at)
```

The returned object exposes `status` and `archived_at`. A running thread has to be interrupted before archiving, and a workflow run's threads can't be archived by the client while the run is open.